A generated client library for a warehouse-robot monitoring tool attaches a short doc comment to each group of API routes. The maintainer wants those comments to state each route's data handling status, and needs to know which Claude routes share one label.

The tool uses Claude Managed Agents (beta, header `managed-agents-2026-04-01`) along with vaults, which store an end user's third-party credentials for use in sessions. The Managed Agents data handling status applies to these endpoints:

- `/v1/agents`
- `/v1/sessions`
- `/v1/environments`

The same comment fits all three. They are not eligible for zero data retention (ZDR), except for self-hosted Managed Agents under Legacy ZDR, and they are not eligible for HIPAA. The comment can add that sessions are stateful resources whose transcripts persist until you delete them.